# Questions and Answers: Operational Settings in the product-legal Plugin

The product-legal plugin in Anthropic's claude-for-legal repository keeps a product counsel profile, and the `/product-legal:customize` skill edits it.

**Where is the escalation chain recorded?**
It sits under People, which lists the user's manager, the GC and the risk committee as that chain. People also holds product partners by surface and the marketing counterpart.

**What falls under Workflow?**
Workflow has three items: matter workspaces, the launch-radar watcher cadence and the launch review template.

**Which tools appear under Integrations?**
The status of Jira, Linear, Asana, Slack and document storage is shown there, along with fallbacks.

**What happens once the command is typed?**
The skill gives Claude six steps. It is to read the config, then show a grouped map of the profile that summarizes each current value in one line. Next it asks what the user wants to change and makes that change. Shared-profile changes are routed to `company-profile.md`. The close tells the user that the next output will reflect the edit and that `/product-legal:customize` can be run anytime.

**What if a new setting clashes with an existing one?**
Claude is told to flag the tension whenever a change would make the profile internally inconsistent. A "fast SLA" alongside "every launch requires GC sign-off" is one example the skill gives. The other is having AI-feature claims scrutiny on while `/ai-governance-legal` has no AI policy commitments set.